**Which agent proxy rule wins when several match?**

More than one rule in a Claude Code agent proxy profile might match the same outbound request from a session. The earliest match in evaluation order settles the outcome, and that order runs from lower numbers to higher ones. To see the number a rule was created with, query the Compliance API at `GET /v1/compliance/activities`, find its `ccr_agent_proxy_rule_created` activity, and read the numeric `priority` field.